**Before I wrap my Claude API calls in a retry loop: what has the SDK already tried by the time I see an error?**

For an ordinary failed request, your handler runs only after the SDK's own retries, if it made any, have failed. A loop of yours would therefore sit on top of those attempts.

Streams that have already started follow a different rule. The API has returned a 200 by then and reports a later problem as an error event inside the stream. The SDK makes no retry for that request, and the error goes to your code (in Python, as `anthropic.APIStatusError`). Continuing the interrupted response is your code's job.